**Moving to bucket storage on Docker Compose: how should the server authenticate?**

*Newish to ops. I'm turning on the Files API for our self-hosted Claude Managed Agents server, and I have a bucket ready. How do I let the server in?*

Pass the server a credential of its own for that bucket. On Docker Compose, don't rely on the host's cloud role, meaning the role attached to the machine itself, because code in a session could take that role and reach every file.

The bucket is your file store, the place that holds each file's contents, and the Files API (in preview) stays off until you provide one. Give only this deployment access to it. You also have to back up and encrypt the store yourself, since the server doesn't encrypt the contents and a database backup doesn't include them.